**Shaping a request to Drive's changes feed**

When a client reads Google Drive's log of modifications, it can send more than the cursor. Eight parameters are accepted alongside the mandatory `pageToken`, as listed by the google-drive plugin's Drive API v3 reference in `anthropics/claude-tag-plugins`. They are `fields`, `pageSize`, `spaces`, `includeRemoved`, `restrictToMyDrive`, `driveId`, `includeItemsFromAllDrives` and `supportsAllDrives`. The wildcard `fields=*` in the example is meant only for exploring, never for production loops. All of these parameters belong to the `GET /changes` endpoint.

```bash
curl -sS -H "Authorization: Bearer ${GOOGLE_ACCESS_TOKEN}" \
  "https://www.googleapis.com/drive/v3/changes?pageToken=${CURSOR}&includeRemoved=true&fields=*"
```